Jonas tracks engagement in a claude.ai project used by his law firm's research staff. On some days an associate he knows was busy in the project shows nothing in the chat figures his script reads.

His script calls List User Activity (`GET /v1/organizations/analytics/users`, in the Claude API's beta organization analytics API) with a `project_id` filter and looks only at `chat_metrics`. With that filter, on any day a member sent a chat message in Chat and Cowork unified, all of that member's project activity for the day is counted in `chat_cowork_unified_metrics.chat` instead of `chat_metrics`. The activity is recorded, just in the other field, and Jonas should read both for each member.

```http
GET /v1/organizations/analytics/users?date=2026-05-05&filter[]=project_id:{id}
```

The endpoint is for Claude Enterprise organizations and needs an API key with the `read:analytics` scope.